**`enforceConsoleSignInOrgList`**

`enforceConsoleSignInOrgList` is a managed-configuration key for Claude Desktop on 3P (third-party). Its name in the app is "Enforce Required organization for Claude Console sign-in", and it is grouped in the Connection category. Many keys in that category have an Admin Console badge, which shows that they also work with Admin Console deployments, but `enforceConsoleSignInOrgList` has no such badge.